# Memo to a platform team: Claude Code behind Vertex AI, gateways and telemetry

To: developers who operate Claude Code infrastructure
Subject: behavior changes in versions 2.1.118 through 2.1.120

**Vertex AI.** Tool search became off by default on Vertex AI in Claude Code 2.1.119 (April 23, 2026). The reason given was an unsupported beta header error, which the new default avoids. Anyone on Vertex AI who wants tool search must opt in using `ENABLE_TOOL_SEARCH`.

**Custom gateways.** If you route traffic through a gateway set in `ANTHROPIC_BASE_URL`, you can control how models are labeled. Release 2.1.118 (April 23, 2026) made the `/model` picker apply the `ANTHROPIC_DEFAULT_*_MODEL_NAME` overrides and the matching `_DESCRIPTION` overrides in that configuration. Review the values you distribute, because users see them in the picker.

**OpenTelemetry pipelines.** Update your event schemas for two fields that came with 2.1.119:

- `tool_use_id` was added to `tool_result` events and to `tool_decision` events.
- `tool_input_size_bytes` was added to `tool_result` events only.

A query that expects the size field on `tool_decision` is looking at the wrong event.

**Traffic attribution for `gh`.** Claude Code 2.1.120 (April 28, 2026) started putting an `AI_AGENT` environment variable into the subprocesses it launches. This allows `gh` to attribute its traffic to Claude Code, and it explains the variable if you come across it while inspecting a subprocess environment.

Ask users to report the output of `claude --version` with any ticket on these topics, since each behavior depends on the release.